A dashboard that refreshes Claude usage and cost figures often should serve them from a cache, and its ongoing polling should run once per minute, the rate supported for sustained use. A job that briefly walks through many pages of a report may send requests faster, since short bursts are acceptable. This is the polling guidance for Claude Console organizations that call the legacy Usage and Cost API.